**Q: If the agent writes the workflow itself in Claude Managed Agents, do I get any say in how a run is organized?**

Yes, through the system prompt. With dynamic workflows (Managed Agents, beta), the agent writes the workflow from what its prompt says, so the prompt can shape how a run does the work as well as when a run starts. Lines worth adding when the job calls for them:

- **A review pass:** a second agent reviews every item, for jobs where a miss is costly.
- **Failure handling:** "One agent failing must not fail the run."
- **Date and time:** "Take the current time inside the workflow and give the date and time to every agent."
- **A time limit:** "Give the run a one-hour time limit."

Word each line for your agent's domain.